Private notes are one of the features of the Windmill HR connector for Claude. They are running notes that a user keeps about colleagues, and only the person who wrote them can see them. Their stated use is to be on hand when review season arrives, so that the author has a record to draw on at that point in Windmill's performance review process.